`go mod init claude-quickstart` starts the Go module for the Claude API quickstart. The program in that module imports four packages:

```go
import (
	"context"
	"fmt"
	"log"

	"github.com/anthropics/anthropic-sdk-go/v2"
)
```

The last import is the Anthropic Go SDK, which code refers to as `anthropic`, as in `anthropic.NewClient()`. The request method, `client.Messages.New`, returns a pair that the example assigns to `message, err`. When `err != nil`, the example stops by calling `log.Fatal(err)` before it reads the message.